**I'm mapping TRES Finance cost basis output into a spreadsheet. What does each field inside the `costBasis` object mean?**

The tres-cost-basis skill in the TRES Finance plugin for Claude Code explains the nested `costBasis` object in `assetBalance` results as follows:

- `costBasis` / `totalCost` is the total cost of current inventory.
- `totalRealizedGains` is net realized gains or losses.
- `totalShortTermRealizedGains` and `totalLongTermRealizedGains` split realized gains by holding period.
- `cogs` is the cost of goods sold for disposals.
- `proceeds` is the total proceeds from disposals.
- `totalRunningInventoryQuantity` is the current inventory quantity.
- `runningBalance` is the running token balance.

The whole object is null if cost basis has not been calculated for that asset-wallet pair.